If Safety Cases and readable copies of prompts and responses stop arriving in your bucket, one cause is that Anthropic can't write to it, because nothing of either kind is delivered there while writes fail. Working requests don't rule this out on Claude Platform or Claude Platform on AWS, where a failure confined to this storage doesn't block them. This is how Enterprise Frontier Safeguards (EFS, beta) handles storage failures for both Transcripts and Safety Correspondence.